**Worked example: cleaning up a Claude Opus 4.6 service for Claude Opus 5.6**

A support assistant built on the Messages API runs on Claude Opus 4.6 and is moving to Claude Opus 5.6. Two leftovers need attention: a speed setting and an MCP server name.

The service still sends `speed: "fast"`, the setting for fast mode. Nobody noticed, because Claude Opus 4.6 can accept it while running at standard speed. Where Claude Opus 5.6 has fast mode, those requests are billed at premium prices. The team wants standard speed, so it removes `speed` and the `fast-mode-2026-02-01` beta header that it was also sending. The basic request body becomes:

```json
{
  "model": "claude-opus-5-6",
  "max_tokens": 4096,
  "messages": [{ "role": "user", "content": "..." }]
}
```

Had the assistant been a Claude Managed Agents agent, `speed` would come out of the agent's `model` object. In C# and Go, those names are `Speed` and `Model`.

Some requests also use the MCP connector with a server named `localhost:8080`. Claude Opus 5.6 rejects that name, which contains a colon, with a 400 error. The team picks `example-mcp`, a short name that uses only ASCII letters and a hyphen, and updates `mcp_servers` and `tools`.

Conversations already in progress need one more edit. Their histories include `mcp_tool_use` blocks whose `server_name` still holds the old value, so each block that is sent back gets the new name. Java and PHP call the field `serverName`, and C# and Go call it `ServerName`. Rewriting it edits earlier turns, so the team plans for possibly dropping the blocks that fail.